# Who Puts Memory on Disk in a Self-Hosted Session

Claude Managed Agents, in beta on the Claude API under the header `managed-agents-2026-04-01`, can run sessions in cloud environments or in self-hosted environments. A memory store is a collection of memory files that the agent works on during a session and whose lasting copy is kept in the store. From the point of view of the code that creates a session, the two kinds of environment look alike. The stores are listed in `resources` at session creation (the field is `Resources` in the C# and Go SDKs), and one session takes at most 8 of them.

What changes is the party that turns a store into files. For a cloud session, Anthropic's infrastructure does that work. In a self-hosted environment the job belongs to the worker, which is the process you run to claim work items and serve their sessions. It downloads every attached store into the sandbox and sends the agent's edits back to the store.

Because the worker carries this responsibility, it has to be one that knows how to mount memory stores. Two kinds qualify. The first is the `ant` CLI at version 1.33.0 or later. The second is `EnvironmentWorker`, which the Python, TypeScript and Go SDKs provide.

One more condition applies when your own code launches the worker. Each work item has a secret, and the launching code must forward that secret to the worker it starts. A team moving a memory-backed agent from the cloud to its own machines therefore keeps its `resources` list as it is and spends its effort on the worker version, the secret and the host.